Email, paid search and social each claim credit for the same orders at the outdoor gear shop where Kenji works as an analyst. His manager wants to know which numbers matter for each channel, which way they are moving and what to change.

The relevant part of Anthropic's Marketing plugin is the `performance-analytics` skill, one of five named areas of guidance that the plugin bundles. It covers key metrics by channel, reporting templates, trend analysis, attribution modeling and optimization frameworks.

Each topic answers part of the manager's request. Key metrics by channel addresses which numbers matter, trend analysis addresses direction, and attribution modeling addresses the dispute over who gets credit for an order. Optimization frameworks speak to what to change, and reporting templates give Kenji a layout. The plugin also has a `/performance-report` command that builds a report with key metrics, trends and optimization recommendations.